**Shape of a text `SDKUserMessage`**

`SDKUserMessage` is the type that a prompt generator yields in the TypeScript Claude Agent SDK, exported by the package `@anthropic-ai/claude-agent-sdk`. A prompt generator is the async generator passed as the `prompt` of `query()` for streaming input. A text message has three top-level fields: `type` set to `"user"`, `message` holding the role and the content string, and `parent_tool_use_id` set to `null`.

```typescript
yield {
  type: "user",
  message: {
    role: "user",
    content: "Explain in two sentences what a message queue does.",
  },
  parent_tool_use_id: null,
};
```